A coding bootcamp instructor named Tomás has a classroom of mixed machines: some MacBooks, a few Linux laptops, and Windows PCs where students open whichever terminal they find first. He wants one slide that gets everyone onto the newest Claude Code.

The native installer, run with no argument, installs the latest version, which is its default. The command depends on the shell. On macOS, Linux, or WSL (Windows Subsystem for Linux):

```bash
curl -fsSL https://claude.ai/install.sh | bash
```

In Windows PowerShell:

```powershell
irm https://claude.ai/install.ps1 | iex
```

In Windows CMD:

```batch
curl -fsSL https://claude.ai/install.cmd -o install.cmd && install.cmd && del install.cmd
```

Tomás puts all three on the slide and adds a hint for Windows students: a prompt showing `PS C:\` means PowerShell, while `C:\` without `PS` means CMD. The CMD line downloads `install.cmd`, runs it, and deletes it afterward.